An accountant started by asking Claude to tidy emails and now relies on it for harder analytical work. His checking is improvised: some days he compares numbers with his records, and other days he just reads and hopes.

Anthropic's Education Report "How people check Claude's work" recommends building a discernment toolkit, meaning an identified set of practices and workflows for validating Claude's work. The recommendation applies as a person starts using AI for more difficult and complex tasks. In the study of 129 Claude Academy participants, a good toolkit was the one thing the most confident discerners had in common.

For the accountant, that means deciding in advance how each kind of output gets validated. The first starter tool the report offers is building tests for the work products he creates most often.